To have the person who made a request check each result before it appears in a Slack channel, an Owner on an Enterprise plan can change one setting for Claude Tag (Claude's presence in Slack). It lives on the Claude Tag admin page among the Personal connectors settings and is labeled `Require human review of every message`. The review gates posting only. Claude Tag still reads the same material, so the setting is no substitute for controlling which systems it can reach.